**Q: What goes in the last argument of `tool()`? TypeScript Agent SDK.**

The fifth argument of `tool()`, the function that defines an MCP tool, is `extras`. It is optional and takes an object with three optional fields:

- `annotations` provides MCP behavioral hints to clients, as a `ToolAnnotations` object.
- `searchHint` is a one-line capability phrase. It appears in the deferred-tool list when tool search is active, meaning tools are deferred instead of being fully loaded into the initial prompt.
- `alwaysLoad`, when `true`, keeps this tool's full schema in the initial prompt instead of deferring it.

```typescript
{
  annotations: { readOnlyHint: true },
  searchHint: "Search the web",
  alwaysLoad: true,
}
```

You can set any subset of these fields or omit `extras` entirely.